**I added up my messages and tool definitions for a Claude API request, and I'm still a few hundred tokens short of explaining the cost. Is something being added that I didn't write?**

Yes. Whenever a request uses `tools`, the Claude API automatically includes a special system prompt that enables tool use. Its size depends on the model and on `tool_choice`, the setting that governs whether Claude decides for itself or must call a tool. On Claude Opus 5, for example, it is 286 tokens with `auto` or `none` and 406 with `any` or `tool`. That figure excludes your tool definitions and the `tool_use` and `tool_result` blocks. It is added to your normal input and output tokens to give the total cost.